**More funds added, still no family tree**

A genealogy service has an agent cross-referencing old ship manifests for a customer. The customer interrupted it earlier, and the session also reached its spending cap. The developer raised the cap, yet nothing moved.

The search is a workflow run, the background multi-agent job in Claude Managed Agents (beta). Raising or removing the session's budget resumes the runs that the budget paused, unless the interrupt also paused them. After a `user.interrupt`, runs might wait for a message telling the agent to carry on.

Order matters here. If the session is `idle` with `budget_reached`, raise or remove the budget first, because a `user.message` returns 400 until then. Next comes the request, shown in Python:

```python
client.beta.sessions.events.send(
    session_id,
    events=[{
        "type": "user.message",
        "content": [{"type": "text", "text": "Please continue your runs."}],
    }],
)
```